Two outcomes show that attestation events are flowing properly from Claude Platform's Compliance API into a security information and event management (SIEM) system: a new activity gets stored, and it gets stored only once. To see the first, have a person attest to a control and keep running the Activity Feed loop until the activity lands. To see the second, repeat the run and confirm no duplicate appears, since the loop skips any `id` it has stored. Together these steps verify a Security posture integration.